**`compact-2026-01-12` and `compact_20260112` side by side**

`compact-2026-01-12` and `compact_20260112` both belong to server-side compaction, where the Claude API summarizes a conversation, but they go in different places.

- `compact-2026-01-12` is the beta name, passed in `betas`.
- `compact_20260112` is the edit type, set on an entry of `context_management.edits`.

The edit's `trigger` has the type `input_tokens`, and its threshold must be at least 50,000 tokens. Compaction has other options too: `pause_after_compaction` and custom `instructions`.